Sofia is debugging an agent that drives a desktop, and her trace shows a long run of tool calls. For each one she wants to see who started it, since not every call has to come straight from the model.

The Claude beta Messages API records this in `caller`, an optional field of type `BetaToolUseCaller` on tool use blocks, the `type: "tool_use"` objects that represent tool calls. `BetaComputerCursorPositionToolUseBlock`, for the computer toolset's `cursor_position` tool, is one block that carries it. The field is described as: "Which party invoked the tool call: the model directly, or a server tool on its behalf."

So there are two possible parties: the model itself, or a server tool acting for the model. Because `caller` is optional, Sofia's trace code must cope with blocks that lack it.